**`claudeMdExcludes` and added directories with console management**

`claudeMdExcludes` and added directories are two Claude Code settings that the Enterprise Admin Console can't set. When an organization manages Claude Code in the terminal and in VS Code from the console, the developer's own settings decide both. Keeping managed settings on the computer beside the console doesn't change this: even with a `managed-settings.json` file, MDM profile, or registry policy still in place, the developer's values are the ones that count for these two.